# A page loader that only understands complete links

A board-game rules bot uses Claude to browse publishers' sites. Its page-loading function assumes that every destination is a complete link and rejects anything else.

That is too narrow for the `navigate` member of a driver for the browser toolset class (beta, Python and TypeScript SDKs). `input.url` can be `"back"`, `"forward"`, or `"reload"`, or a URL that your URL policy allowed. The URL comes exactly as Claude wrote it, possibly with no scheme. Anthropic's example therefore has `backend.goto`, part of your own automation wrapper, add `https://` to a schemeless URL, just as the example policy does. The member reports the page's `url`, `status`, and `title`:

```typescript
protected override async navigate(
  ctx: BetaToolsetCallContext,
  input: BetaBrowserNavigateInput
): Promise<BetaBrowserNavigateResult> {
  const page = await this.backend.goto(input.url, input.tab_id);
  return { url: page.url, status: page.status, title: page.title };
}
```

The SDK doesn't check schemes, so the driver must refuse unintended ones such as `javascript:` and `file:`.